**Store both `cost_code` and its `tkey_` ID**

A sync job that extends a tag key's value list and then labels claude.ai projects needs two identifiers for the same category. Adding to the list calls for the ID, such as `tkey_011CApj74oBi3YEPAowfXi4W`, while labeling a project calls for the name, such as `cost_code`. In the Python SDK for the beta Claude Enterprise project tag endpoints, the ID goes to `project_tag_keys.values.create` and the name goes into the `tags` map of `projects.tags.update`.

```python
import anthropic

client = anthropic.Anthropic()
apps = client.beta.organization.apps

apps.project_tag_keys.values.create("tkey_011CApj74oBi3YEPAowfXi4W", value="CC-2075")
apps.projects.tags.update(
    "claude_proj_01KGp4eZNug9ri4kE35RSppq", tags={"cost_code": "CC-2075"}
)
```